**`BatchCreateRequest`: the wrapper around a single batched request**

`BatchCreateRequest` wraps one request in a Message Batch, the group of requests that the Anthropic Rust SDK submits together to the Claude API. Its builder has two inputs. `.custom_id(id)` receives the identifier picked by the caller, and `.params(params)` receives a `BatchCreateRequestParams` value holding the model, messages and token limit.

```rust
let request = BatchCreateRequest::builder()
    .custom_id("request-1")
    .params(params)
    .build();
```